**Q: We've got a stack of old unpaid claims, and my staff spend a lot of their week chasing payers by hand. I figured the Substrate Claim Status plugin for Claude is aimed at exactly that sort of work. Am I reading it correctly?**

Yes, that matches the uses named in its Claude marketplace listing. The listing says: "Use it to follow up on aging claims, investigate outstanding A/R, and reduce manual payer follow-up." A/R is accounts receivable, the money still owed.

Your old unpaid claims fall under the first two uses, and the hand-chasing of payers falls under the third. Those three uses are the listing's own description of what Substrate Claim Status is meant for. The plugin checks healthcare claim status from within Claude, and using it requires a Substrate account.